**Trying to stretch 5-minute cache entries to an hour**

Resending a conversation unchanged at the longer duration failed to prolong its 5-minute prompt cache entries in Anthropic's Messages API tests. On Claude Haiku 5.5, Claude Sonnet 5.5, Claude Opus 5.5 and Claude Fable 5.1, the resend read those entries in 31 of 31 cases, yet a repeat 8 minutes afterward found nothing to read in 12 of 12. This is how a 1-hour cache request behaves when it contributes no new content.